**Got a long `eyJ...` string from SPIRE. Is there a shell one-liner that shows what's inside?**

Yes. That string is a bare JWT-SVID, an ordinary signed JWT. Pipe it into this filter:

```bash
jq -rR 'split(".")[1] | gsub("-";"+") | gsub("_";"/") | @base64d | fromjson'
```

The filter splits the token on dots and keeps the second segment, which is the payload. It then replaces `-` with `+` and `_` with `/`, base64-decodes the result and parses it as JSON. When verifying Workload Identity Federation for the Claude API, read three claims in the output: `iss` should be your registered OIDC Discovery Provider URL, `sub` the workload's SPIFFE ID, and `aud` should contain `https://api.anthropic.com`.